`skill_id` is an optional String argument of the `anthropic_beta_skill` data source in the Anthropic Terraform provider. It holds the unique identifier for the skill. The data source also exposes a read-only String attribute, `id`, with the same meaning. For both, the provider's documentation cautions that the format and length of IDs may change over time.

```terraform
variable "skill_id" {
  type = string
}

data "anthropic_beta_skill" "example" {
  skill_id = var.skill_id
}

output "skill_id" {
  value = data.anthropic_beta_skill.example.id
}
```